Users of Mei's writing app watch an empty panel while Claude composes a long document as the argument to her save function. She wants the text to appear as it is written.

Custom tools in the Claude Messages API have an optional field for this, `eager_input_streaming`, with three settings. With `true`, tool input parameters are streamed incrementally as they are generated, and types are inferred on the fly instead of the full JSON output being buffered. With `false`, streaming is disabled for that tool, even if the fine-grained-tool-streaming beta is active. With null, the default, behavior follows the beta headers.

```json
{
  "name": "save_document",
  "eager_input_streaming": true,
  "input_schema": {
    "type": "object",
    "properties": { "text": { "type": "string" } },
    "required": ["text"]
  }
}
```

Mei sets `true` on `save_document` and can set `false` on any other tool whose input she does not want streamed.